**Q: My understanding is that `/revise-claude-md` searches the whole directory tree for memory files, not just the top folder. Is that right?**

That is right, with a cap on the results. The `/revise-claude-md` command in the claude-md-management plugin, from Anthropic's claude-plugins-official repository, gives Claude this shell command for its second step:

```bash
find . -name "CLAUDE.md" -o -name ".claude.local.md" 2>/dev/null | head -20
```

The search starts at the current directory and matches two file names, `CLAUDE.md` and `.claude.local.md`. The `2>/dev/null` part discards error messages, and `head -20` keeps only the first 20 lines of output. Claude then decides which file each addition belongs in.